**Zoom WebSockets setup effort**

Zoom WebSockets are rated as the more complex option to set up by the `setup-zoom-websockets` skill, part of the partner-built Zoom plugin for Claude. The skill gives two reasons: an access token is needed, and a connection is needed. Zoom webhooks, the alternative way of receiving Zoom events, are rated as simpler to set up because they need just an endpoint URL.